After a reviewer's comment, Hana edited two more files for her already open pull request, which has auto-merge turned on. She asked Claude to take care of it, yet the new edits never appeared on the pull request.

She ran `/ship`, the Claude Code command that opens a pull request and keeps Claude working on it. When the pull request is already open, the message `/ship didn't commit your uncommitted work` means that `/ship` left newer work off it. Causes include a public repository, auto-merge turned on, and a merge or cherry-pick in progress.

The message decides her next step. If it gives a `git push` line, Hana commits the work herself and then runs that line. If it doesn't, she runs `/ship` again when the message says to.